Roughly 20 to 30 real requests are enough to decide whether a single Claude API tradeoff, like a lower effort level, should be kept or reverted. They can come out of production logs or be hand-written, and they must stay the same for each configuration tested. They are not enough for the final production cutover, which calls for about 50 cases. A fixed set of this kind supplies the inputs of a minimal eval.